**Shell commands running outside the sandbox on a Linux SSH host (Claude Desktop)**

In a Claude Desktop SSH remote session, shell commands on a Linux host can run outside Claude Code's sandbox even though the policy has a sandbox or the host's managed settings enable one. That happens when the sandbox can't start because a package is missing and no setting requires the sandbox. The two packages are `bubblewrap` and `socat`. Inspect the host before adding them. On a host that disallows user namespaces, or that maps logins to a confined SELinux user, installing both can cause all sandboxed shell commands to fail.